`anthropic` 1.x, the Claude API's Python SDK, drops API surface that had been deprecated for a long time and that still existed in 0.x. Code written against 0.x that uses this deprecated surface has to be edited during the upgrade. The removal is one of three headline changes in 1.x, alongside the move from `httpx` to `httpx2` and the Python 3.10 minimum.